A child-safety system prompt is a technical measure that Anthropic may provide to tailor product experiences for minors. If Anthropic provides one, organizations that let minors interact directly with products incorporating Anthropic's API(s) should implement it as part of a comprehensive suite of safety measures. It should not be the only safeguard, because technical measures of this kind are not infallible and should be used together with the organization's own safety features.